**Task notification notices in Claude Code**

A task notification notice is text that Claude Code prepends to the task notifications it sends to the model. The notice says that the notifications are automated events. One subkind is handled differently: for `scheduled-trigger`, Claude Code prepends another notice, which also frames the delivery as an assigned task. In the TypeScript Agent SDK, the subkind of a notification turn is readable from `origin.subkind` on the `SDKResultMessage`.